Support staff at an API reseller re-registered a sailing-charter company under a new customer label. The charter company's trip-planning chats, kept as message threads on the Claude API, now fail to continue and then reappear as new threads.

Both labels are IDs of `passthrough` user profiles, which represent companies that buy API access from a reseller. A conversation is meant to carry one such ID throughout. After a switch between a `passthrough` ID and any other ID, or no ID, a request to continue a message thread returns a `404` error. The SDK thread helper responds by replaying the conversation in a new thread, which explains the new threads.

The same switch can also drop earlier thinking blocks. To avoid further breaks, the reseller stores one `uprof_` ID on the customer record and sends it in `anthropic-user-profile-id` on every request in each conversation.